**Schema entries in clinical-note-extract**

An extraction schema for Anthropic's clinical-note-extract skill (repository anthropics/healthcare) has one entry per variable to be extracted from a clinical note. An entry holds at most three keys: `desc`, which is required, and `finding` and `check`, which are both optional. There is no `type` enum. The description says what to look for, and the value is returned as whatever primitive the note stated: a string, a number or null. This entry uses all three keys:

```json
"primary_dx":  { "desc": "primary diagnosis as the clinician stated it",
                 "finding": true,
                 "check": {"kind": "terminology", "via": "icd10cm"} }
```